An engineer at a property management firm keeps a hand-written table that maps words like "leak" and "rent" to the functions her Claude assistant should receive. Tenants keep phrasing things in ways the table misses.

Semantic tool discovery replaces that table. The Claude Cookbook recipe "Tool search with embeddings" (November 24, 2025) implements it client-side, in the application's own Python code, with the `anthropic`, `sentence-transformers` and `numpy` packages. Embeddings, numeric representations of a text's meaning, are used to match a natural language query to relevant tools. Claude can therefore find the right capability without seeing all available tools upfront.

Claude calls a `tool_search` tool with a query, and her code runs the match, using a search function that the recipe names `handle_tool_search`:

```python
query = tool_input["query"]
top_k = tool_input.get("top_k", 5)
tool_references = handle_tool_search(query, top_k)
```

Returning the matches in a tool result needs the beta header `advanced-tool-use-2025-11-20`.